**Which event carries the tool argument text in Anthropic's Python stream helper, and where do I get the assembled result afterward?**

Watch for events of type `input_json`; their `partial_json` attribute holds the fragment. After the loop, and while still inside the `with` block, call `stream.get_final_message()`. The full input sits in `block.input` on content blocks of type `tool_use`.

```python
with client.messages.stream(
    max_tokens=65536,
    model="claude-opus-5-6",
    tools=tools,
    messages=messages,
) as stream:
    for event in stream:
        if event.type == "input_json":
            print(event.partial_json, end="", flush=True)
    final_message = stream.get_final_message()

for block in final_message.content:
    if block.type == "tool_use":
        print(block.input)
```

For large parameters to print as Claude writes them, the tools need `"eager_input_streaming": True`, which enables the Claude API's fine-grained tool streaming and leaves the streamed JSON unvalidated.